Typed access to the Claude API from Ruby comes in a single dependency. Types and docstrings are supplied in YARD, RBS, and RBI, with Sorbet types included, and any application on Ruby 3.2.0 or a later version can use the library. That library is the Anthropic Ruby SDK, and its gem is called `anthropic`. To list it in your `Gemfile`, run the Bundler command:

```bash
bundle add anthropic
```